## How a self-hosted worker handles memory stores in Claude Managed Agents

In Claude Managed Agents, an environment created with `config.type: "self_hosted"` runs tools on infrastructure you control. Memory stores attached to a session there are materialized by the SDK worker, `EnvironmentWorker` (Python, TypeScript or Go SDK), which keeps a local working copy. The `ant` CLI worker and the C#, Java, PHP, Ruby and Rust SDKs don't mount stores, and the feature is not available on Claude Platform on AWS or Claude Models on Google Cloud (Anthropic managed).

The worker goes through four stages after claiming a work item, the queued unit that represents a session.

**Download.** Each store is copied to a mount path under `/mnt/memory/`, and the worker authenticates with the work item's per-session `secret`. The store's name determines the path, so "User Preferences" lands in `/mnt/memory/user-preferences/`. No field lets you choose another location. Cloud sessions use the same path, and the session's system prompt tells the agent about it.

**Grant access.** The directories are added to the file tools' `allowed_roots`. Stores attached with `access: "read_only"` also go into `read_only_roots`. The agent then handles memories with `read`, `write`, `edit`, `glob` and `grep`, like any other files.

**Reconcile.** After tool calls, and no more than once per sync interval (15 seconds by default), the worker writes remote changes to disk and uploads whatever the agent modified.

**Tear down.** When the session ends, the worker performs one last sync, spends up to 30 seconds flushing pending uploads, and deletes the store directories.